**A pull request upgrading us to Anthropic's Python SDK 1.x uses `>=1,<2` and labels it "unverified". Why the range, and why the label?**

That's the fallback for when the author couldn't look up published versions of the `anthropic` package, for example because there was no network access. The normal route is to confirm that a 1.x release exists and use the newest one. Lacking that check, this requirement keeps the project on the 1.x line:

```text
anthropic>=1,<2
```

The label is accurate, because nobody has yet confirmed that an installable release satisfies the range. To clear it, run `pip index versions anthropic` from a connected machine, or read the `releases` keys from `curl -s https://pypi.org/pypi/anthropic/json`, and confirm a 1.x version is listed.